# Self-test: Enterprise Frontier Safeguards (EFS) on Amazon Bedrock

Mark each statement true or false, then compare with the answers.

1. A Business Associate Agreement (BAA) with the cloud provider makes it acceptable to use EFS on Bedrock for traffic that includes protected health information (PHI).
2. A company that has a BAA with Anthropic can get EFS on Bedrock today.
3. Once AWS confirms zero data retention for Claude Opus 5.6 on Bedrock, other models can also be used without the organization's own Amazon S3 bucket.
4. Data retention on Bedrock may not match the description in Anthropic's EFS guide.
5. An organization that wants the Cyber Verification Program alongside EFS on Bedrock has something to look up first.

## Answers

1. **False.** Traffic that contains PHI stays out of EFS, and a BAA with the cloud provider doesn't change that rule.
2. **False.** For a company with an Anthropic BAA, EFS isn't currently available on Bedrock.
3. **False.** AWS's confirmation removes the bucket requirement for Claude Opus 5.6, and it shouldn't be read as covering anything else. For any other model, ask AWS before running it without a bucket.
4. **True.** EFS on Bedrock is a beta. During that period, data retention and some controls can work differently from the guide's account, and AWS is the place to ask for specifics.
5. **True.** The organization should check what the Cyber Verification Program needs on Amazon Bedrock.